**Planning a hands-off round? Check what the patch touches**

Before letting a round of eval hill-climbing on a Claude-powered app proceed with nobody watching, compare the files in its patch with the guarded list. An edit to a guarded path means that the following eval run halts until it is approved, and the user has to see the diff and give an OK first. The halt is the `--approve-harness` stop, and the list that triggers it is `harness_paths` in the loop's state file, `_state.json`.